**Decision Record: Why Block Chose Claude in Databricks, and Which Model for What**

Block, the company behind Square, Cash App and Afterpay, needed a model to power codename goose, its open source AI agent. Anthropic's case study shows four considerations behind the setup Block adopted.

**Existing platform.** Databricks was already Block's primary data engineering platform and had been for years, with its Spark capabilities handling data processing. Combining it with large language models (LLMs) and Block's internally built technology was a way to democratize data access across the company.

**Measured performance.** Block benchmarked models and found that Claude had consistently outperformed others in goose to date. Claude 3.5 Sonnet became the only model to consistently reach 100% success on those tests. Bradley Axen, Principal Data and Machine Learning Engineer, said the Claude family performed best on the tasks Block specifically cares about measuring.

**Credential handling.** Security was a critical factor. According to Axen, Block connects to Databricks using OAuth with short-lived credentials. Every employee therefore gets access to the LLMs without Block distributing or managing API keys. The same infrastructure lets Block "flip a switch and make new models available to everybody."

**Fit between model and task.** Block particularly valued Claude's tool use and code generation, and it did not route everything to one model. At the time of the case study, the split was:

| Task | Model Block chose |
|---|---|
| Complex data analysis requiring sophisticated reasoning | Claude 3.5 Sonnet |
| Requests requiring more steps and planning | Claude 3.7 Sonnet |